**Clearing what Claude has accumulated in a Slack channel**

Over time a Slack channel in Claude Tag gathers session transcripts, memory that Claude carries from one session to the next, scheduled tasks called routines, and published artifacts. One operation deletes all four kinds of data, and a session that is still running is not exempt. That operation is channel removal, exposed as Remove Slack Channel in the Claude Tag API, which is in beta and limited to Claude Enterprise organizations.